Nothing but a terminal window is available to a student building a flashcard maker on a train, and she wants to see a record of each Claude call as it happens.

An OpenTelemetry tracer provider that prints to the console works with the Anthropic TypeScript SDK. It is assembled from three classes in `@opentelemetry/sdk-trace`: `TracerProvider` holds a `SimpleSpanProcessor`, which in turn holds a `ConsoleSpanExporter`. A span is the timed record of one operation.

```typescript
import { trace } from "@opentelemetry/api";
import {
  ConsoleSpanExporter,
  SimpleSpanProcessor,
  TracerProvider,
} from "@opentelemetry/sdk-trace";

const provider = new TracerProvider({
  spanProcessors: [new SimpleSpanProcessor({ exporter: new ConsoleSpanExporter() })],
});
trace.setGlobalTracerProvider(provider);
```

Note the shapes: `spanProcessors` is an array, and the exporter is passed as the `exporter` property of an object. Once the provider is registered, ahead of the first call to be traced, each span prints to the console.